**Recovering a refresh whose answer was lost**

Suppose your back end refreshes a customer's OAuth tokens and the network drops before the new pair arrives. You can repeat the call once with the same refresh token, provided `auth.claude.com` receives it within 30 seconds of replacing that token and the token was at least 30 seconds old at replacement. The repeat yields another access and refresh token, and the undelivered pair stops working. This 30-second allowance for a replaced refresh token belongs to Linked billing in Claude Platform OAuth (beta), where per-customer tokens bill only their own customer.